Whether a tight bore gets reamed, or a 0.001 in flatness can be held without grinding, is a process assumption that an estimator should see before hours are derived. The sample data in the claude-for-manufacturing geometry estimate contract, from Anthropic, puts both in plain view. For flatness on datum A, the estimator is asked to confirm against demonstrated capability that facing on the mill in op 30 is enough, and that request is an entry in `questions_for_estimator`. The reaming choice, "bore reamed to hold KC-1", appears on op 20 in its `assumptions` list.